**Claude Sheets: limits at launch and export options**

Claude Sheets, the spreadsheet Claude builds and edits with users, had only simple spreadsheet functionality when it launched in beta on November 10, 2026, and Anthropic said it was working on adding more. Users who need the full functionality of Excel can export the file to .xlsx or CSV, or use Claude for Excel. Work can also continue in partner tools including Airtable, Asana, monday.com, and Smartsheet.